Pre-Meeting Setup is a Zoom Apps SDK pattern described in the partner-built Zoom plugin in Anthropic's knowledge-work-plugins repository. It uses the two instances of a Zoom App that can run at once. The user configures settings in the main client instance, which stores them in state. The meeting instance calls `connect()` and listens, and when `onConnect` fires it sends `postMessage('getSettings')`. The main client instance receives that request through `onMessage` and answers with `postMessage(settings)`. The meeting instance then receives the settings and applies them to the meeting.